**Recipe: a complexity-gated advisor reminder (Python SDK)**

Reminding an executor model to call the advisor tool (beta) increases consults, including on trivial tasks that don't need one. For a mixed workload, either raise `NUDGE_TURN` to 3 so two-turn tasks end first, or gate the reminder on a task-complexity signal that your application already computes. This recipe takes the second route, with `claude-haiku-5-5` as executor and `claude-opus-5-6` as advisor. `task`, `is_complex` and `run_your_tools` (which returns `tool_result` blocks) come from your own code.

```python
client = anthropic.Anthropic()

NUDGE_TURN = 2
MAX_TURNS = 10
NUDGE_TEXT = (
    "You have not consulted the advisor yet. If the task has a non-obvious "
    "design decision or a failure mode you haven't ruled out, call advisor "
    "now before committing to an approach."
)

tools = [
    {"type": "advisor_20260301", "name": "advisor", "model": "claude-opus-5-6"},
    # ... your other tools
]
messages = [{"role": "user", "content": task}]
advisor_called = False

for turn in range(1, MAX_TURNS + 1):
    response = client.beta.messages.create(
        model="claude-haiku-5-5",
        max_tokens=4096,
        betas=["advisor-tool-2026-03-01"],
        tools=tools,
        messages=messages,
    )
    messages.append({"role": "assistant", "content": response.content})
    advisor_called = advisor_called or any(
        block.type == "server_tool_use" and block.name == "advisor"
        for block in response.content
    )
    if response.stop_reason == "pause_turn":
        continue
    if response.stop_reason != "tool_use":
        break

    results = run_your_tools(response.content)
    if results:
        messages.append({"role": "user", "content": results})
    if is_complex and turn == NUDGE_TURN - 1 and not advisor_called:
        messages.append({"role": "user", "content": NUDGE_TEXT})
```

Each pass stores the full assistant content first. A `pause_turn` sends the request again so that the pending server tool completes, and every stop reason other than `pause_turn` or `tool_use` exits the loop, which runs at most 10 turns. The reminder is appended after the tool results of the turn before `NUDGE_TURN`, and only for complex tasks with no advisor call so far. Its wording is conditional: it asks for a call when a non-obvious design decision or an unexcluded failure mode exists.